Whenever Owen has Claude Code start work in a separate checkout of his Rails app, the app fails to boot because `.env` is missing. He has been copying the file over by hand each time.

A git worktree is a fresh checkout, so untracked files are absent by default. Claude Code's `.worktreeinclude` file lists gitignored files to copy from the main repository into each new worktree. Owen creates it at the repository root, using `.gitignore` syntax:

```text
.env
```

Only files that match a pattern and are also gitignored get copied. Claude Code reads the list when Claude creates a worktree through `--worktree`, the `EnterWorktree` tool, or a subagent with `isolation: worktree`. The file is project-only and meant to be committed, so Owen's teammates get the same list.